**`invalid case.yaml` error naming `graders`**

An `invalid case.yaml` error that names `graders` is what `claude plugin eval` (Claude Code v2.1.269 or later) reports when a test case has no grader. The case fails to load. A grader is a pass/fail check on what Claude produced, such as a regex over the reply, whether a particular tool was called, or a rubric judged by a second model. Every case needs at least one.